**Q: I've been reading spreadsheet models with openpyxl for a while. Am I right that getting both formulas and values means loading the file twice?**

Yes. Anthropic's xlsx skill explains that a single `load_workbook` pass cannot give you both. The default load returns formula strings with no values, and a load with `data_only=True` returns the cached values with the formulas gone.

```python
formulas = load_workbook('model.xlsx')
values = load_workbook('model.xlsx', data_only=True)
```

Take care with the second object. The skill calls `data_only=True` destructive if you save: that workbook no longer holds any formulas, so saving it replaces every formula with a literal, and the change is permanent.